The import-price-list skill, included in the Claude marketplace plugin Store Manager for Horoshop by MakeBox, compares a supplier price list, a spreadsheet or a pasted table with a Horoshop (Хорошоп) catalog. After approval, it updates prices, stock and new products. One trigger phrase that the plugin's listing gives for the skill is "update prices from this file".